Rebuilding an unchanged application can break its calls to Claude Opus 4.6 on Amazon Bedrock if the rebuild pulls in a newer Anthropic SDK. The symptom is a possible 400 error on the `bedrock-runtime` endpoint, and every Claude model numbered 4.6 or lower is exposed to it. The fix for SDK users is to stay on their current SDK version and lock it where it gets installed. The cause is the value the newest SDK sends by default, which these models don't support on Bedrock: API version `2026-10-21`.